If a custom Skill that Claude generated in a chat is missing from your Skills list, you can add it yourself. The file Claude produced contains the structured skill, so begin by downloading it. After that, open Customize > Skills in the Claude app and click Add. The option that takes the downloaded file is called Upload skill.